Joe Tustin, Principal Technologist, Applied AI at Cyera, described how employees were reallocating their time with Claude in Anthropic's Cyera case study. "People are finding it's not that it was never part of their job, but they never had time to do that part of their job," he said. Tustin also thought that people enjoyed it a lot more once they reached the point of creating things because they were having fun.